**Our incident policy says to act on confirmed exposures only. Does that bar work for MCP tunnel tokens in Claude Enterprise?**

It is too high. The leak response for a Claude Enterprise MCP tunnel has two triggers: finding a connect token or setup token where others can read it, or suspecting that someone copied one. Suspicion is enough by itself, so adjust the policy for these credentials.

Waiting for evidence leaves access open. A copied connect token could let someone take requests meant for your MCP servers, and a setup token lets its holder add or revoke a certificate authority until it is revoked. In either case an Owner or Primary Owner starts immediately on the tunnel's page, opened from **Organization settings > Tunnels** in claude.ai.